`@anthropic-ai/vertex-sdk` is the npm package that adds support for Claude Models on Google Cloud (Google managed) to the Anthropic TypeScript SDK.

```bash
npm install @anthropic-ai/vertex-sdk
```

Installing it provides the `AnthropicVertex` client. The package applies to the Google managed offering specifically. Claude Models on Google Cloud also comes in an Anthropic managed form, which is served by a different package, `@anthropic-ai/google-cloud-sdk`, and a different client that is in beta.